**Why would the doc-coauthoring skill have Claude ask me not to fix the draft myself? It seems quicker to open the doc and change a sentence.**

The reason the skill gives is that describing changes helps Claude learn your style for future sections. The doc-coauthoring skill, in Anthropic's anthropics/skills repository, tells Claude to include a note when it drafts the first section, asking you to indicate what to change instead of editing the document directly. It offers two examples of such feedback: "Make the third paragraph more concise" and "Remove the X bullet - already covered by Y". Claude then makes those edits itself. Direct edits are still handled: if you make them and ask Claude to read the document, it is told to keep your changes in mind for later sections.